Knitters using a pattern helper can flip a "think harder" switch in the middle of a chat. The replies from before the switch contain only answer text, so the developer planned to start a fresh conversation at that point, fearing that the mixed history would be rejected.

No restart is needed when the request uses adaptive thinking on the Claude API. With adaptive thinking, an assistant message that has no thinking block is valid, and that includes history from a model or a setting that didn't think. A thinking block is the part of a response's `content` that holds Claude's reasoning.

The app sends the earlier text-only assistant messages exactly as stored. From the switch onward, it adds each response's full `content` to `messages` as one unchanged assistant message, including any thinking blocks that the response contains.